An e-learning provider on Claude Platform on AWS is estimating how much administration it can put into its deployment pipeline. The wish list has a workspace per course team, a spend report and automatic member invites.

On Claude Platform on AWS, only these Admin API endpoints are available:

- **Workspaces:** create, get, list, update and archive on `/v1/organizations/workspaces`.
- **External keys**, for customer-managed encryption keys (CMEK): register, get, list, update and delete on `/v1/organizations/external_keys`. Attaching a key to a workspace validates it.
- **Telemetry destinations.**
- **Compliance settings:** get and update on `/v1/organizations/compliance_settings`, to read and change the Compliance API setting.
- **Usage and Cost Analytics API** (beta): `/v1/organizations/analytics/usage` and `/v1/organizations/analytics/cost`.

Workspaces and the spend report can be automated; invites aren't on the list. Requests use the platform's base URL and credentials.